`mount_path`, `authorization_token` and `checkout` are fields of a `github_repository` resource, the object that mounts a GitHub repo into a Claude Managed Agents session (beta `managed-agents-2026-04-01`, sent in `resources` on `POST /v1/sessions`). The path where the repo appears, such as `/workspace/repo`, is set by `mount_path`. The GitHub token, of the form `ghp_...`, goes in `authorization_token`. A branch is selected through `checkout`, an object with `"type": "branch"` and a `name`.

```json
{
  "type": "github_repository",
  "url": "https://github.com/owner/repo",
  "mount_path": "/workspace/repo",
  "authorization_token": "ghp_...",
  "checkout": { "type": "branch", "name": "feature-branch" }
}
```